**Grammar-constrained sampling**

Grammar-constrained sampling is the mechanism behind strict tool use in the Claude API. When a tool definition sets `strict: true`, the API first compiles the tool's JSON Schema into a grammar, meaning a set of rules that says which tokens may come next at each point in the input. While Claude writes the tool call, each next token must be one that the grammar permits. If the schema types `revision` as an integer and the call has reached `"revision":`, then `3` is allowed, while `"3"`, `three`, `3.0` and `null` are all excluded.

```json
"revision": {"type": "integer"}
```